Seven questions, delivered together in a single batch, gather what is needed to screen an invention when the user has neither pasted nor uploaded a disclosure. They cover the invention itself, the problem it solves, its differences from what came before, the inventors and timing, any public disclosure with its date and place, whether the invention is in use or only planned, and its technology area. Asking them one by one is ruled out by the invention-intake skill, which belongs to the ip-legal plugin in Anthropic's claude-for-legal repository.